**A first conversation about lowering a Claude API bill**

**Engineer:** Our summarization service costs more than we'd like. Can you tell us where the money goes?

**Consultant:** Does the service write `response.usage` to a log on each request? A typical day of those records would give us the real cache hit rate, the input/output split and the thinking-token spend, and reading them costs no API calls.

**Engineer:** It doesn't. We discard everything except the text.

**Consultant:** Then logging usage is the first change I'll propose. It counts as a free win, meaning output quality is untouched. Until it ships, I'll estimate from the code that builds your requests. Can you get usage and cost reports, or at least the bill total?

**Engineer:** Neither, from my seat.

**Consultant:** In that case my ranking will carry no dollar amounts and no percentages. Each lever gets a relative size, such as largest, medium or small, or an order-of-magnitude band.

**Engineer:** Can you at least judge whether prompt caching would get hits? We have no timestamps, only a daily request count.

**Consultant:** A count allows a rough answer. Convert it to lambda, requests per second, assume Poisson arrivals, and compute `1 - e^(-lambda·TTL)`, where TTL is the cache entry's lifetime:

```python
import math

def poisson_hit_rate(requests_per_day, ttl_seconds):
    lam = requests_per_day / 86_400   # requests per second
    return 1 - math.exp(-lam * ttl_seconds)
```

**Engineer:** So we'd know the hit rate.

**Consultant:** We'd have an approximation, good enough to help decide which bucket caching belongs in. The measured rate arrives once the usage log is running.